Skill scanning in Claude Desktop remains off until an administrator enables it, even though it is no longer a beta feature. It became generally available for third-party (3P) deployments on 2026-12-01, when v18.19841.1 dropped the Beta label from the setting that controls it, `skillScanningEnabled`.